**I'm fairly new to this. If I start a plugin with WP Repo Standard, do I have to make the GitHub repo myself first?**

No, the command creates it. In WP Repo Standard, a Claude marketplace plugin, the new command starts a WordPress plugin from wordpress-plugin-boilerplate:

```
/wp-repo-standard:new
```

Its listing describes the steps: it renames everything, resets the version to 1.0.0, creates the GitHub repo, applies the protected-main settings and pushes. So the result is a renamed copy of the boilerplate at version 1.0.0, pushed to a new GitHub repo with a protected main branch. For a plugin or theme repo that already exists, the matching command is `/wp-repo-standard:adopt`.